The developer-experience lead at a logistics firm built a dashboard of which Claude Code skills get used. She wants to separate the skills that engineers start by typing a command from the ones Claude starts on its own.

Claude Code reports skill use through an OpenTelemetry event named `claude_code.skill_activated`. Version 2.1.126 changed it in two ways. The event now fires for user-typed slash commands, and it carries a new attribute, `invocation_trigger`, that records how the skill was invoked. The attribute takes one of three values: `"user-slash"`, `"claude-proactive"` or `"nested-skill"`.

On 2.1.126 or later, she can group the events by `invocation_trigger` and count each value separately, with `"user-slash"` covering the slash commands her engineers typed.